Claude Frontier Academy rests on Anthropic's view that talent is one of the most pressing issues in AI implementation. Anthropic says a small team of high-agency people, given the right skills and access to Claude, can transform an entire company. In its account, the hard part is building that depth of talent: engineers with the highest level of AI fluency who can take Claude from an idea to a system in production.